**The first content block is plain text, so Claude didn't call my tool, right?**

*My code only inspects `content[0]`.*

That check can miss calls. In the Claude API, a `text` block may come before the `tool_use` block in the same assistant response. A call to a client tool, meaning one that your code runs, shows up as `stop_reason: "tool_use"` together with one or more `tool_use` blocks, so scan the whole array:

```json
{
  "model": "claude-opus-5-6",
  "stop_reason": "tool_use",
  "role": "assistant",
  "content": [
    { "type": "text", "text": "I'll check the current weather in San Francisco for you." },
    {
      "type": "tool_use",
      "id": "toolu_01A09q90qw90lq917835lq9",
      "name": "get_weather",
      "input": { "location": "San Francisco, CA", "unit": "celsius" }
    }
  ]
}
```

Server tools produce a different response: Claude runs them internally and incorporates their results directly.